Staff at a regional car dealership group always sign in to Salesforce at the company's own login address. Their administrator wants the sign-in that Claude Desktop opens to use that familiar page and not the shared Salesforce login page.

The setting is the authorization server on the `salesforce` managed MCP server entry, which connects the Salesforce plugin to Salesforce's hosted MCP server. The standard value is `["https://login.salesforce.com"]`. To send users to the org's My Domain login page, she enters that URL in its place, for example:

```json
["https://yourorg.my.salesforce.com"]
```

She replaces the shared URL and doesn't list both, because the entry takes exactly one URL as the authorization server. In the Enterprise Admin Console the field is **Authorization server**; with MDM or a bootstrap server it is `authorizationServer` inside `oauth`. Devices need outbound HTTPS access to the login host.